A car-wash chain's C# scheduling app should let Claude check the forecast for a branch. The developer wants the description of the inputs and the code that does the work kept together.

`BetaRunnableTool` in Anthropic's C# SDK does that for the beta tool runner. Its `Definition` holds the tool's JSON schema, and its `Run` delegate executes when Claude calls the tool.

```csharp
var getWeatherTool = new BetaRunnableTool
{
    Name = "get_weather",
    Definition = new BetaTool
    {
        Name = "get_weather",
        Description = "Get the current weather in a given location.",
        InputSchema = new InputSchema
        {
            Properties = new Dictionary<string, JsonElement>
            {
                ["location"] = JsonSerializer.SerializeToElement(new { type = "string" }),
            },
            Required = ["location"],
        },
    },
    Run = (toolUse, _) =>
    {
        var location = toolUse.Input["location"].GetString();
        return Task.FromResult<BetaToolResultBlockParamContent>(
            $"Weather in {location}: 20°C, sunny"
        );
    },
};
```

The schema declares a required `location` string, and the delegate reads that value from `toolUse.Input`.